**Q: Everyone who adds the PubMatic connector to Claude gets the same set of tools, right?**

No. In the PubMatic MCP connector for Claude, the available tools depend on your PubMatic account type. The marketplace listing assigns its capabilities to three groups: Publisher, Buyer or Activate Advertiser, and Demand Partner. Once you authenticate, the connector shows only the tools that your account is entitled to. As an example, creating sites and ad tags is listed for Publisher accounts, managing Activate media buys is listed for Buyer or Activate Advertiser accounts, and DSP onboarding is listed for Demand Partner accounts. Two people with different account types can therefore see different tools.